**The `cma-server.session` label on Docker Compose**

`cma-server.session` is the container label that identifies a session's sandbox when self-hosted Claude Managed Agents runs on Docker Compose. Its value is the session ID. Filtering `docker ps -q` by the label and passing the result to `docker kill` stops the sandbox:

```bash
docker kill $(docker ps -q \
  --filter label=cma-server.session=sesn_local_011CZkZAtmR3yMPDzynEDxu7)
```

Replace the ID with your session's, and pause the session's own agent beforehand. With your own workers, stop the container or VM that runs the session's tools instead.